While testing a Ruby weather tool for a farmers' cooperative, Inés notices that some government warnings come without advice on what to do. Her tool has promised five string fields per warning, and copying the data straight across leaves a `nil` in one of them.

A Model Context Protocol (MCP) tool that declares an output schema must return structured content that conforms to it, so required fields need values. The `get_alerts` tool in the Ruby MCP SDK weather tutorial supplies a fallback for each field that the National Weather Service omits:

```ruby
properties = feature["properties"] || {}
{
  event: properties["event"] || "Unknown",
  area: properties["areaDesc"] || "Unknown",
  severity: properties["severity"] || "Unknown",
  description: properties["description"] || "No description available",
  instructions: properties["instruction"] || "No specific instructions provided"
}
```

Here `feature` is one entry of the response's `features` list. Two names change along the way: `area` is read from `areaDesc`, and `instructions` from the singular `instruction`.